**Splitting each user's tokens by model, product or other dimension**

Knowing a user's total is sometimes not enough; a Claude Enterprise administrator may want it divided by model, product or inference speed. Nine dimensions are available: `model`, `product`, `speed`, `context_window`, `inference_geo`, `rbac_group_id`, `slack_channel_id`, `claude_tag_category` and `claude_tag_user_id`. They match the set that the bucketed `/usage_report` endpoint accepts, and `claude_tag_user_id` does not work together with `rbac_group_id` or the `rbac_group_ids[]` filter. On the legacy Claude API endpoint `GET /v1/organizations/analytics/user_usage_report`, these dimensions are passed in the `group_by[]` parameter.